A technical writer sees Claude mention a README file in the conversation and wants to fix a typo herself. That works, but when she later tries to alter `.mcp.json` the same way, the text won't change.

Both results are expected in a local session in the Code tab of Claude Desktop. Clicking a file path in the chat opens that file. The file pane, the tab's built-in file editor, lets her edit files that lie inside the session's working directory, which covers the README.

Some files are view-only in the pane, among them `.mcp.json` and `.claude/settings.json`. To change one, she opens it in another app: she right-clicks the path, chooses **Open in**, and picks an installed editor such as VS Code, Cursor, or Zed.